**We use Claude through Google Cloud's own managed offering. Can I budget fast mode from Anthropic's per-token price table?**

That table isn't the authority for your platform. On Claude Models on Google Cloud (Google managed), Google Cloud sets the prices for Claude fast mode, the premium option that gives up to 2.5x higher output tokens per second. Base your budget on the cloud platform pricing for that offering.

Check which Google Cloud offering you're on, because there are two with similar names: Claude Models on Google Cloud (Google managed) and Claude Models on Google Cloud (Anthropic managed). The rule about Google Cloud setting fast mode prices concerns the Google managed one, where Google Cloud also manages rate limits and quotas.